An artifact, in Anthropic's Claude, is anything Claude makes for you that you would put in front of someone else. The category is broad: it covers designs, decks, documents, code snippets, single-page websites, images, diagrams and flowcharts, dashboards, and small interactive tools. Each artifact opens in its own window beside the conversation where it was requested. From there you can edit it, come back to it at a later time, and share it with other people.